While tuning a code-review bot on the Claude API, a developer tries a different model and effort setting and sees cost jump. She notes that this combination is expensive and moves on. She had verified caching once, on the first day.

That conclusion may be wrong. Changing a lever such as model or effort can silently turn a healthy prompt cache into a cost regression that looks like model behavior. The cache is per-model, and on the Messages API the top-level effort shapes the rendered prompt, so either change can affect caching.

The fix is to re-verify cache health after every model or effort decision, including each step of the model × effort walk, the search across combinations of model tier and effort. At each step she checks that breakpoints are set, the prefix has no dynamic content, and `cache_read_input_tokens` is nonzero. A check at setup alone is not enough.